**Q: Soft delete and a retention policy only protect data, so turning them on for our Claude customer-owned bucket can't hurt. Correct?**

It can hurt. For a Google Cloud Storage bucket used as customer-owned storage in Enterprise Frontier Safeguards (beta), changing what Anthropic's Terraform setup file created can lose data or end Anthropic's access to the bucket. Settings that sound protective are included.

Leave all of these off:

- soft delete
- a retention policy
- object retention
- a default hold
- Requester Pays

Two more rules apply to the same bucket. Versioning has to stay on, and you must not add a lifecycle rule that deletes objects.